**We run three EKS clusters in one AWS account. I assumed a single federation issuer would cover all of them for the Claude API. Is that right?**

No, you need three. With Workload Identity Federation you register one issuer per EKS cluster, because every cluster has its own unique OIDC issuer. The `issuer_url` you register has to be an exact match for the `iss` claim in the service-account token that the cluster projects into the pod.

Get each cluster's URL from the AWS CLI:

```bash
aws eks describe-cluster \
  --name <cluster-name> \
  --query "cluster.identity.oidc.issuer" \
  --output text
```

The result has the form `https://oidc.eks.us-west-2.amazonaws.com/id/6FA42E7BFDE8549CB...`. Register the output unchanged as `issuer_url`.